**Development Partner Program eligibility and zero data retention**

The Development Partner Program, in which organizations voluntarily share Claude Code sessions with Anthropic for service improvement and model training, excludes one group of accounts outright. Accounts on Anthropic's zero data retention agreement are not eligible. For these accounts, the option to join the Development Partner Program does not appear in settings at all.